"The Drive connected here looks like <account>; is that yours, or should I use an upload?" That one-line question is what Anthropic's Small Business plugin tells Claude to ask in two situations: when no business context (the owner's business name and website domain) exists yet, and when the connected document-store account does not match it. Claude is to hold off on every read until the owner replies. The instruction belongs to the first rule of the plugin's shared `tenant-scope.md` file.